Amara is building a typed client library for her company's internal tooling. For the call that fetches one version of an Artifact, she has to decide which request headers her wrapper always sends and which it lets callers leave empty.

The Compliance API endpoint Download Code Artifact Version Content, `GET /v1/compliance/apps/code/artifacts/{artifact_id}/versions/{version_id}`, lists two request headers. The first, `anthropic-version`, is a string and is not marked optional, so Amara's wrapper sends it on every call, with a value such as `2026-10-21`. The second, `x-api-key`, is an optional string, so her type definition can allow it to be absent.

A request without `x-api-key` can present the Compliance API key another way, as a Bearer token: `Authorization: Bearer $ANTHROPIC_COMPLIANCE_API_KEY`. Amara's wrapper can use that form alongside the version header.